**Q: We've accumulated a lot of running automations over the years. How do I find which ones need a look, using the ActiveCampaign plugin for Claude?**

Run the plugin's audit command:

```
/automation-audit
```

This slash command reviews active automations in ActiveCampaign and surfaces the ones worth attention. The review covers entered/completed counts, likely drop-off, stale workflows and recommendations. Note the wording in the plugin's listing: drop-off is described as "likely", and the automations under review are the active ones. For designing, troubleshooting or optimizing an automation, the plugin has a separate component called automation-builder.